MCP servers, Git hosts, and OAuth authorization servers are destinations that a self-hosted Claude Managed Agents server reaches on your say. You allow the MCP servers, you allow the Git hosts for the repositories that sessions use, and you list the authorization servers for workload authorization grants. Token endpoints have their own condition. Both the endpoints that refresh `mcp_oauth` vault credentials and the endpoints that the listed authorization servers name are contacted only if their hosts appear in `mcp.allowed_hostnames`.